`web_fetch`, a server tool that the Claude API runs, is held back when Claude calls it directly in the same group of parallel calls as a client tool. The first response shows the `server_tool_use` block with no result. Once you return the client `tool_result` blocks, the API performs the fetch. The continuation's `content` begins with the `web_fetch_tool_result` block, continues with the newly generated text, and arrives with a fresh `stop_reason` such as `end_turn`.